**Which Python SDK arguments filter and split Claude API usage by workspace?**

*I know the workspace ID and the dates. What's the call?*

Use `client.beta.organization.analytics.usage.list(...)`, the Python SDK method (under the `beta` namespace) for the Usage and Cost Analytics API:

```python
client = anthropic.Anthropic()

rows = client.beta.organization.analytics.usage.list(
    starting_at="2026-09-01T00:00:00Z",
    ending_at="2026-09-08T00:00:00Z",
    time_bucket_width="1d",
    workspace_ids=["wrkspc_01JwQvzr7rXLA5AGx3HKfFUJ"],
    group_by=["workspace_id"],
)
```

Filtering and splitting are separate arguments. `workspace_ids` is a list of `wrkspc_`-prefixed IDs that selects which workspaces to report on, while `group_by=["workspace_id"]` breaks the results down per workspace. The period is bounded by `starting_at` and `ending_at`, both timestamps in the form shown. Setting `time_bucket_width="1d"` returns the usage in daily buckets.